The Zoom Chatbot API button-action pattern, as laid out in the Zoom plugin's team-chat skill in Anthropic's knowledge-work-plugins repository, has three steps. First, the app sends a message card containing `actions.items[]`, and every button in that list carries a unique `value`. Second, when a button is clicked, Zoom sends `interactive_message_actions` to the app's webhook. Third, the app's handler looks at the button's `value` and routes the request accordingly.